**Got a lat/long, need the airports around it. Does Amadeus Travel Builder do that, and how far out?**

It does, out to a maximum of 500 km. The `nearest-airports` component of the Amadeus Travel Builder plugin for Claude is for writing application code that calls the Amadeus Travel Builder APIs to turn a geographic coordinate, given as latitude and longitude, into airports within a radius of that point. The radius is configurable, with 500 km as the upper limit stated in the plugin's marketplace listing. That listing also names relevance as a basis for ranking the airports that come back.